**The growth screen in idea-generation**

The growth screen in the idea-generation skill, part of Anthropic's anthropics/financial-services repository, looks for six traits. Revenue should be growing more than 15% year over year and earnings more than 20% year over year. It also seeks revenue acceleration, meaning the growth rate itself is increasing, along with expanding margins. Return on invested capital should exceed 15%, and net retention should be strong, which for SaaS (software-as-a-service) companies means above 110%.